Before a pilot, a security reviewer at a home-goods company asks whether the assistant's protections survive if the team changes how it runs the agent, and whether the demos can be exposed as they are.

In Claude Commerce Agents (anthropics/commerce-agents), fencing, provenance gates, caps, memory validation and the merchant approval gate all run inside the tool call. They therefore hold on all three paths: the Messages API, the Agent SDK and Managed Agents. Two things are different. The analysis budgets and memory extraction are runtime features, so the reviewer should check which paths they apply to.

The file to read is `docs/safety.md`, which lists each rule with its module and paths and says what a deployment adds first. On the second question, the examples have no authentication, and the MCP servers bind to loopback.